A freelancer is building a tool that captures web pages for a marketing agency. It fails in two ways: sometimes the address it receives is simply wrong, and sometimes the capture breaks in a manner that only a picture explains. She wonders whether she needs two error mechanisms.

One class covers both. `ToolError` in the Anthropic TypeScript SDK, thrown from a tool's `run` function under the beta tool runner, accepts either a simple string or an array of content blocks.

```ts
import { ToolError } from '@anthropic-ai/sdk/resources/beta/messages';

// Simple string
throw new ToolError('Invalid input: URL must start with https://');

// Content blocks showing what went wrong
throw new ToolError([
  { type: 'text', text: 'Failed…' },
  { type: 'image', source: { type: 'base64', data: errorScreenshot, media_type: 'image/png' } },
]);
```

The runner catches the error and returns its content to the model with `is_error: true`. If the error comes from a browser or computer toolset, only its text blocks are sent.